**Lint rules for Claude API tool definitions**

These rules suit an automated check that reads each request's tool list. A user-defined (client) tool is one the developer defines with a `name`, `description` and `input_schema`. A server tool is one such as `web_search`, `code_execution` or `mcp_toolset`. The field `eager_input_streaming: true` makes a tool's input stream as it is generated, without the API buffering and validating it first.

**T1: vague name.** Flag names that hide the purpose. `search_database`, `send_email` and `get_weather` pass; `do_thing` does not.

**T2: bare property.** Every input property should carry its own `description`.

**T3: free text for a closed set.** A parameter that accepts only a fixed list of values should declare that list with `enum`.

**T4: inflated `required`.** Only parameters the tool truly needs belong in `required`. The rest should be optional and fall back to defaults.

**T5: missing eager flag.** When the request is streamed, each user-defined tool should set `eager_input_streaming: true`. Treat a request as streamed if it goes through `client.messages.stream(...)`, passes `stream=True`, or uses the tool runner (beta) with streaming on. Suppress this rule when the client cannot handle invalid JSON; the flag should then be left off.

**T6: eager flag with no stream.** On a non-streaming request the API ignores `eager_input_streaming`, so remove it.

**T7: eager flag on a server tool.** The field is not valid on server tools. A request that mixes `web_search` with a custom `send_email` tool sets it on `send_email` alone.

T1 to T4 apply to every user-defined tool. T5 and T6 require the checker to know how the request is sent, and T7 requires it to tell the two kinds of tool apart.